The Estate and tax brief skill, included in Anthropic's Claude for Financial Advisors plugin, checks a client's estate plan against actual account titling and beneficiaries. It also looks back at the prior year's taxes and can create follow-up tasks in the firm's CRM, the system that holds client records. The aim is that mismatches surface for the advisor to review.